**Once-per-session tool approval in Claude Desktop v1.21459.0**

An administrator who configured once-per-session approval on Claude Desktop v1.21459.0 (2026-07-14) still saw a prompt each time a tool was used. The approval flow that asks once per session was not yet switched on in that release, so the new setting behaved the same as the `ask` value. It was nonetheless valid in managed configuration. The value in question was `ask-session`, set on `orgPluginSettings[].tools.permission`.